**The `system` parameter under automatic prompt caching**

`system` holds the system prompt in a Claude Messages API call, and under automatic prompt caching it can remain an ordinary string. Automatic caching is turned on by a `cache_control` argument at the top level of the request, so no text block has to be built to carry the marker. A Python SDK example:

```python
response = client.messages.create(
    model="claude-opus-5-6",
    max_tokens=16000,
    cache_control={"type": "ephemeral"},
    system="You are an expert on this large document...",
    messages=[{"role": "user", "content": "Summarize the key points"}]
)
```